Three Opus models, three Sonnet models and one Haiku model can get automatic, token-triggered conversation summaries on the Azure-hosted option of Microsoft Foundry. The Opus versions are Claude Opus 4.8, 5 and 5.5; the Sonnet versions are Claude Sonnet 5, 5.5 and 5.6; the Haiku version is Claude Haiku 5.5. These seven are the complete set for threshold compaction, a Messages API beta, on Microsoft Foundry (hosted on Azure).